**Our nightly sync updates limits on all workspaces, and an archived one came back 400. I had coded for 404, since it's effectively gone. Bug?**

That is the expected status. The Set Workspace Rate Limits endpoint in Claude Platform's Rate Limits API (`POST /v1/organizations/workspaces/{workspace_id}/rate_limits/{rate_limit_id}`) answers an archived workspace with a 400 error, the same status it uses for an invalid request.

A 404 has two other causes: the workspace isn't found, or `rate_limit_id` names a rate limit group that the workspace can't use. A 404 therefore doesn't prove that the workspace is missing, so check both IDs in the path. To see the groups you can set limits for, call the workspace list endpoint with `include_inherited=true`. For the nightly sync, skip archived workspaces before sending. The endpoint isn't available on Claude Platform on AWS.